The Claude Security launch offer, which provides promotional credits to Claude Enterprise organizations until December 31, 2026, requires no sign-up. Credits apply automatically to usage in the new Claude Security experience, and projects that were moved to the new experience are covered. Usage in the earlier version of Claude Security was not covered; scans that ran there were charged as usual. Claude Security is Anthropic's codebase vulnerability scanner, in beta.